**I can't tell what the HIPAA status is for the Claude feature where the model picks its own reasoning depth. Is it eligible, and for which endpoint?**

The feature you mean is adaptive thinking, and it is HIPAA eligible. With adaptive thinking, Claude weighs each request and determines whether to reason before answering and how much.

One endpoint is named as applicable: `/v1/messages`, the Messages API endpoint. That scope covers both parts of the feature's data handling status, HIPAA and zero data retention. The two statuses read slightly differently. HIPAA is listed as eligible, while zero data retention is listed as eligible with restrictions that apply to Covered Models.